`https://api.anthropic.com/v1/compliance/activities` is the Claude Platform Compliance API Activity Feed endpoint, and a GET request to it filtered on `cmek_preserve` returns Access Transparency's preservation events, which record content that Anthropic kept past standard retention. The request sends an `x-api-key` header and `anthropic-version: 2026-10-21`; this curl example also sets `limit=50`. Access events are fetched the same way, with `anthropic_access` as the filter value.

```bash
curl --fail-with-body -sS -G \
  "https://api.anthropic.com/v1/compliance/activities" \
  --data-urlencode "activity_types[]=cmek_preserve" \
  --data-urlencode "limit=50" \
  -H "x-api-key: $ANTHROPIC_COMPLIANCE_ACCESS_KEY" \
  -H "anthropic-version: 2026-10-21"
```